**Executor model and advisor model: glossary entry**

*Executor model* and *advisor model* are the two roles in the advisor tool, a beta feature of Claude Platform. The executor is the faster, lower-cost model. It performs the task and generates most of the tokens. The advisor is the higher-intelligence model that the executor consults in the middle of generation. After reading the conversation, the advisor writes a plan or a course correction, and the executor carries on with the task.